A bootcamp student named Theo has an empty folder and a plan: a command-line assistant in TypeScript that lets Claude use tools from a Model Context Protocol (MCP) server. He is unsure which packages belong in the project and which are needed only for development.

The TypeScript version of the "Build an MCP client" tutorial gives him the exact setup. It requires Node.js 24 or higher and the TypeScript MCP SDK 2.0.0 or higher. On macOS or Linux he runs:

```bash
mkdir mcp-client-typescript
cd mcp-client-typescript
npm init -y
npm install @anthropic-ai/sdk @modelcontextprotocol/client dotenv
npm install -D @types/node typescript
touch index.ts
```

The three regular dependencies are the Anthropic SDK, the MCP client package and `dotenv`. The two dev dependencies, installed with `-D`, are `@types/node` and `typescript`. All of the client code goes in `index.ts`. In Windows PowerShell, Theo would use `md mcp-client-typescript` for the directory and `new-item index.ts` for the file.